**How message thread errors behave on the Messages API**

Message threads are a beta feature of the Claude Messages API, enabled with the `message-threads-2026-08-12` header. A create request (`"thread": {"type": "create"}`) stores the conversation on the server. Each continue request then sends only the new messages plus the `id` of the previous response in `previous_message_id`.

Five coded errors are specific to threads, and all of them arrive before the model runs. A request rejected this way consumes no tokens and leaves both the thread and its expiry time as they were. The code sits in `error.details.error_code`. The four 400 errors carry `error.type` `invalid_request_error`, and the single 404 carries `not_found_error`.

The 404 is `thread_not_found`, which means the API can no longer continue the thread. Recovery is called a replay: the client sends the whole conversation, new messages included, in a fresh create request.

Among the 400s, `thread_fingerprint_mismatch` concerns fixed fields, the request fields whose values must match those stored with the thread. A thread keeps a fingerprint of them, alongside the conversation sent to the model and the `system` and `tools` from the create request, and checks later requests against it. When one differs, the error message names the fields. The client either restores the original values or starts a new thread with the changed ones.

`thread_unsupported_request` signals a feature or organization setting that threads don't support. Removing the feature fixes it, as does sending the full conversation without `thread`. The remaining two codes, `thread_already_continued` and `thread_continue_in_flight`, concern repeated or overlapping continues from one response `id`.

Not every 400 has a code. A continue request that omits `previous_message_id`, or that includes `system` or `tools`, gets a 400 with no `error_code`.